`user_ids[]` combined with any `updated_at.*` bound is a deprecated pattern on the Compliance API's List chats endpoint for Claude Enterprise. After September 22, 2026, the combination will be rejected with a 400 error. To keep a custodian set (a group of named users) current by update time, run the organization-wide `order_by=updated_at` walk without `user_ids[]` and select those users' chats from the results. The user-filtered listing remains the tool for exports ordered by `created_at`.